**Questions and answers: one-command responses to Claude Code 2.1.359 changes**

Several behavior changes in Claude Code 2.1.359 (January 5, 2027) can be handled with a single command.

*My Foundry deployment now runs at medium effort. How do I get high back?*
Run `/effort high`. The release moved the default effort from high to medium, as for current models, for Mythos Preview and for model names that Claude Code doesn't recognize. Foundry deployment names and gateway aliases are examples of such names.

*A settings file with a trailing comma is suddenly blocking commands. Why?*
A breaking change let the deny, ask and `sandbox` rules apply from settings files that contain a mistake, a comment or a trailing comma. `claude doctor` lists the affected files so that you can fix them.

*My heap snapshot has no message text. Can I include it?*
Use `/heapdump --with-text`. Plain `/heapdump` began leaving message text out. It still keeps sizes plus the names of classes, functions and properties, which can come from your data.

*My agent team's lead session runs an older version. Will teammates keep listening to it?*
The release announced that, from March 2, 2027, new split-pane teammates refuse messages from a lead still on 2.1.323 to 2.1.347. Either restart the lead or run `/config teammateMode=in-process` in it.